**Q: How precise do the links need to be in an asset-comps write-up? Could Claude just point to ClinicalTrials.gov or the company's site and let readers search?**

Homepages are not accepted. The asset-comps writing style guide in Anthropic's anthropics/life-sciences repository requires specific URLs. A trial links directly to its study page using the NCT number, its ClinicalTrials.gov identifier, and a paper uses its PubMed ID (PMID):

```
https://clinicaltrials.gov/study/<NCT ID>
https://pubmed.ncbi.nlm.nih.gov/<PMID>/
```

The guide says to avoid DOI redirects when a PubMed ID is available. For company materials, the link goes to the specific press release or presentation. The guide marks `https://clinicaltrials.gov` as bad because it is the homepage, and marks a bare company address as bad because it requires navigation.